A travel company keeps everything in one AWS account: the Claude coding helper that its engineers use and the itinerary chatbot that the public uses. It was the simplest arrangement early on. Now a developer is preparing to connect that account to the company's Anthropic organization.

Before linking in Anthropic's Verification Portal, a company with both kinds of use should keep them in separate cloud accounts. Internal use means assistants, coding help or data analysis for you or your team. Customer use means a product or service that people outside the business use, even a free one.

The split matters later in the flow. For an AWS account or Google Cloud project, the portal can ask what the account is used for, some access levels work only with Internal use, and changing the answer takes Anthropic support. The developer moves the chatbot and the coding helper into different accounts first.